**Console Admin API key: a limit in EFS storage setup**

A Console Admin API key can't save buckets or encryption keys for Enterprise Frontier Safeguards (EFS, beta) on Google Cloud, even though those calls belong to the Admin API. The credential that works is an admin access token obtained through the `ant` CLI. That token is short-lived, so when a call answers with a 401 error, export it again:

```bash
export ANTHROPIC_AUTH_TOKEN=$(ant auth print-credentials \
  --profile admin --access-token)
```